Suppose an application wants Claude to look at a machine's resources, find running Python processes or extend the search path. Resources can be checked with `df -h && free -m`, processes examined with `ps aux | grep python`, and the environment set up with `export PATH=$PATH:/new/path && echo $PATH`. These system tasks are a common pattern for the bash tool in the Claude API, a client tool whose commands Claude requests and the application runs.